Signing in through a browser is one reason an MCP server interrupts a Claude Code task to ask for user input. Such a request carries an address, for example `"url": "https://auth.example.com/login"`, rather than the `requested_schema` seen in form requests. A Claude Code `Elicitation` hook recognizes it by `"mode": "url"` in its JSON input, and the name for it is URL-mode elicitation. Accepting one from a hook bypasses the dialog, which leaves the address unopened.